The option called "your own server certificate" is mandatory for a Claude Enterprise MCP tunnel in two situations. The first is that the key of the certificate authority (CA) must be kept out of the deployment. The second is that you deploy with `kubectl apply` or Kustomize. "Your own CA" is not enough for either. Under the mandatory option you create the CA, an Owner or Primary Owner adds it in claude.ai, and you issue and renew the server certificate for the tunnel stack's proxy.